AfterShip Post-Purchase lets Claude act on shipments and returns, not only report on them. With the user's confirmation, Claude can correct shipment records, retrack stalled parcels, mark a final delivery status, and move returns through approval, receiving, and resolution. The plugin's Claude marketplace listing says that these actions are "always scoped to your organization and your own AfterShip role."